**Decision guide: settling on an effort level in Claude Code**

Effort is the dial in Claude Code that sets how much work the model puts into a task. The questions below help you pick a level and justify it.

**Where do I begin?** Start at the default, which is tuned for each model to the level where most tasks finish without overspending. Watch the result, then adjust by a single level and run the task again.

**Which direction do I move?** Go down for a task you know is simple, and keep stepping down until quality drops. Go up when the work needs many turns and double-checking, or when you cannot quickly check the output yourself.

**How do I see what a level used?** Run this command in the session:

```
/usage
```

It shows what the current session consumed. Look for the session's token total, since the remainder of the screen depends on your plan.

**How do I tell whether more tokens were worth it?** Token totals show what was spent, and the output shows what was received. One way to see both is to give the same CSV-to-JSON scripting prompt to fresh sessions at low, default and max effort, then open the three resulting scripts next to each other. Whatever one run built beyond another is the part you paid extra for.

**What do I tell a coworker or an admin?** After several rounds of starting at the default, observing and shifting one level, you will know the level a task requires, and you can explain why from what you saw in those runs.